**Q: What's a "modifier" in a Claude prompt? An example would help.**

A modifier is wording added to an instruction that asks for higher quality and more detail, and it can improve what current Claude models (Claude 4.6 and later, plus Claude Haiku 4.5) produce. Here is a bare instruction:

```text
Create an analytics dashboard
```

And here it is with modifiers attached:

```text
Create an analytics dashboard. Include as many relevant features and interactions as possible. Go beyond the basics to create a fully-featured implementation.
```

The task is identical in both. The two added sentences tell Claude how ambitious the result should be. Adding such framing is one of the adjustments to make when bringing prompts over from earlier Claude generations.